The Claude Skills Cookbook states that Claude's Skills feature requires three beta headers on API requests. `code-execution-2025-08-25` enables code execution for Skills. `files-api-2025-04-14` is required for downloading the files that get generated. `skills-2025-10-02` enables the Skills feature itself. The cookbook lists all three under the heading "Required Beta Headers" in its API configuration instructions.